A session start in the Claude Agent SDK for TypeScript can end early for several reasons, each with its own value. If the updated Consumer Terms still await an answer, the value is `consumer_terms_review_in_terminal` or `consumer_terms_accept_on_web`. If `--resume` has no conversation to load, it is `resume_target_not_found`. Those three came in release 0.3.334. If the managed `disableSideloadFlags` setting refuses a flag or launch option, the value is `sideload_flags_disabled`, from release 0.3.331. All four belong to `startup_failure_reason`.